At what moment does Claude Managed Agents decide that an agent has spent enough? The decision comes just before each request to the model: if consumed list cost has reached the cap, the thread pauses and the request waits. Since the platform runs this gate itself, a developer who needs a spend limit should not poll usage and interrupt the session by hand. The feature to use is the session budget, set when the session is created.